**Q: How do I give a Google Cloud role to Claude Tag in just one Slack channel, with no service account involved? And do I URL-encode that wimse thing?**

Grant the IAM role on the resource directly to that channel's agent, which is Claude's identity in one Slack channel. In a Claude Tag Google Cloud connection without a service account, the member is a `principal://` identifier that ends in the agent's full subject. Write the subject unescaped, exactly as it is:

```text
principal://iam.googleapis.com/projects/123456789/locations/global/workloadIdentityPools/claude/subject/wimse://identity.anthropic.com/org/<your organization ID>/agent/<agent ID>
```

Here `123456789` stands for your project number and `claude` for your workload identity pool's ID. Roles in this form are granted on each resource Claude will use. You can copy a channel's subject from its **Advanced** tab in Claude's admin settings.